Before each recording, a podcast studio's tool compiles a background dossier on the guest, using one Claude Opus 5.5 agent at `medium` effort. The producers want dossiers faster and cheaper, and they ask the developer how much improvement is realistic.

Anthropic measured a close match to this setup. A single Claude Opus 5.5 agent at `medium` effort was told that time matters and was shown the elapsed time on every request. On the median task of DRACO, a research benchmark, its time dropped by 47% and its cost by 60%. Its average score came out 4.1 points lower.

The savings describe the typical task, while the score loss is an average. The developer can add both signals to the dossier agent, then compare old and new dossiers on the studio's own guests before deciding whether that loss is acceptable.